**Counts, timestamps and seconds: the units in Claude API limit headers**

Each rate limit header on a Claude API response has its own unit, and a client has to parse it accordingly. Together the headers report the limit being enforced, the current usage and the reset time.

The `anthropic-ratelimit-*` family tracks four quantities: `requests`, `tokens`, `input-tokens` and `output-tokens`. Each quantity has three headers, with the suffixes `-limit`, `-remaining` and `-reset`, which makes twelve headers in all.

*Timestamps.* A `-reset` header names a moment. `anthropic-ratelimit-output-tokens-reset`, for instance, is the time at which the output token limit is fully replenished, written in RFC 3339, a standard date-and-time format. The reset headers for requests, tokens and input tokens work the same way.

*Seconds.* `retry-after` names a duration: the number of seconds to wait until the request can be retried.

*Rounded counts.* The three token `-remaining` headers are rounded to the nearest thousand, so they are approximate. `anthropic-ratelimit-requests-remaining` counts the requests left before rate limiting begins.

A second family follows the same conventions and applies to Priority Tier only. It covers input and output tokens:

| Header | Value |
| --- | --- |
| `anthropic-priority-input-tokens-limit` | Maximum Priority Tier input tokens within any rate limit period |
| `anthropic-priority-input-tokens-remaining` | Input tokens left, to the nearest thousand |
| `anthropic-priority-input-tokens-reset` | Full replenishment time, RFC 3339 |
| `anthropic-priority-output-tokens-limit` | Maximum Priority Tier output tokens within any rate limit period |
| `anthropic-priority-output-tokens-remaining` | Output tokens left, to the nearest thousand |
| `anthropic-priority-output-tokens-reset` | Full replenishment time, RFC 3339 |